US-only inference is an organization setting for Claude Enterprise. Inference is the model processing that happens when Claude generates a response, and this setting keeps that processing within the United States. While the setting is on, all of the organization's inference runs on servers located in the US. Its scope is inference alone: it has no say over where the organization's data is stored or where connected third-party services process data. The setting is offered on usage-based Enterprise plans.